`agent_toolset_20260401`, the prebuilt agent toolset in Claude Managed Agents that includes `bash`, `write` and `edit`, must never be handed to the SDK's session tool runner when the session uses a cloud environment. In that environment Anthropic runs these tools on the session's container, and giving them to the runner would make the sandbox's commands run on your own machine too. What the runner (Python, TypeScript or Go) should receive is the complete set of custom tools that this client answers.